Leo writes a live chat assistant in Ruby. He wants a say in how fast a request to Claude is served, and he wants to record that in his logs next to token counts.

Version 1.80.0 of the Anthropic Ruby SDK, released on 2026-10-15, added the `speed` parameter to Messages, along with `usage.speed`. On that version or later, Leo can set `speed` on a Messages request and log `usage.speed` from the response's usage data.

Two other additions in 1.80.0 may affect his team's tooling. The thinking types in model capabilities gained `between_tools`, so code that inspects a model's capabilities can see that value. The release also began returning a Console organization's usage-tier spend cap as a spend limit. That entry is read-only, so an admin script can display it but should not try to change it.